**Q: It seems simplest to let the agent pass `approved: true` along with the payee and amount when it calls my payment tool. Any reason not to, in Claude Managed Agents?**

**A:** Yes: every one of those values would come from the agent. When a custom tool takes a risky step in a Managed Agents session with async tools (beta, header `managed-agents-2026-04-01`), fill your approval records from the approver, not from anything that the agent sends. Take the step's values from your own records too. A refund tool, for example, should accept only the refund's ID and look up the payee itself. Your code then checks the approval that the approver recorded before it performs the step.